A developer at a hotel chain hooks Claude up to the room-booking system that runs inside the company network. The status in claude.ai says **Ready**, so he rules out connectivity and spends an hour rereading his server code, yet no tools appear.

On an MCP tunnel's page in Claude Enterprise, **Ready** doesn't show that the tunnel client in his install is connected. He has to check the tunnel client's connection separately, and if the client never connects, its `doctor` command points to the check that fails.

A second status on that page does settle a question. While the page shows **Needs certificate**, Claude sends the tunnel no requests. Had he seen that label, the silence on his booking server would have been expected until the tunnel had a certificate.